The Zoom Cobrowse SDK is not a separate product: it is a feature of the Zoom Video SDK. The get-started guide in the Zoom plugin for Claude lists two requirements for using it. One is a Zoom Workplace account that has SDK Universal Credit. The other is a Video SDK app in Zoom Marketplace.